Tines, as described in its Claude marketplace listing on claude.com, lets users connect three kinds of things: templates, send-to-story workflows and custom tools. The listing says users can then make these accessible to external MCP clients, meaning outside applications that connect over the Model Context Protocol. Its wording is "Connect templates, send-to-story workflows, and custom tools and make them accessible to external MCP clients."